**Decision guide: web, mobile or desktop for Claude**

Anthropic offers Claude on the web, on mobile and as a desktop app. According to Anthropic's Claude product overview page, the desktop app is optional. These questions help settle where to begin.

**Does the work live on your own computer?** If so, Anthropic suggests starting with the desktop app. It adds what the web and mobile versions can't reach: the folders and applications on the user's own machine. Versions exist for macOS, Windows and Windows (arm 64).

**Is access to local folders and applications unnecessary?** Then the desktop app is not needed. Claude runs on the web and on mobile, where both iOS and Android are supported.

**Do you need to hand off work while away from your desk?** A task can be started from a phone. Claude keeps working on it in the cloud even when the laptop is closed, and the user can check in, redirect the work or review the result from anywhere.

**Which plan are you on?** The answer decides whether assigning tasks from a phone is already available. On the Pro, Max, Ultra and Team plans it is available automatically. Enterprise plans can opt in, so an Enterprise user should not assume that it is already available.

The Download page shows all of the app options.